**How to handle spend limit increase requests with the Anthropic Go SDK**

These steps use beta methods of anthropic-sdk-go, all under `client.Beta.Organization`. A spend limit increase request is represented by the type `anthropic.BetaSpendLimitIncreaseRequest`.

1. List the requests. Call `SpendLimits.IncreaseRequests.List(ctx, query)` with an `anthropic.BetaOrganizationSpendLimitIncreaseRequestListParams` value. It sends GET /v1/organizations/spend_limit_increase_requests and returns a `*pagination.PageCursor[anthropic.BetaSpendLimitIncreaseRequest]`.
2. Open a single request. `SpendLimits.IncreaseRequests.Get(ctx, spendLimitIncreaseRequestID)` sends GET /v1/organizations/spend_limit_increase_requests/{spend_limit_increase_request_id} and returns `*anthropic.BetaSpendLimitIncreaseRequest`.
3. If you want the user cost report before deciding, call `Analytics.UserCostReport.List(ctx, query)` with `anthropic.BetaOrganizationAnalyticsUserCostReportListParams`. It sends GET /v1/organizations/analytics/user_cost_report and returns a `*pagination.ReportPageCursor[anthropic.BetaAnalyticsCostUsersItem]`, a different page type from the one in step 1.
4. Approve or deny. Each method takes the request ID and a body, and each sends a POST to the request's path with `/approve` or `/deny` appended.

```go
if approve {
	// body type: anthropic.BetaOrganizationSpendLimitIncreaseRequestApproveParams
	_, err := client.Beta.Organization.SpendLimits.IncreaseRequests.Approve(ctx, requestID, approveBody)
	return err
}
// body type: anthropic.BetaOrganizationSpendLimitIncreaseRequestDenyParams
_, err := client.Beta.Organization.SpendLimits.IncreaseRequests.Deny(ctx, requestID, denyBody)
return err
```

The snippet discards both results, which have different types. `Approve` returns `*anthropic.BetaOrganizationSpendLimitIncreaseRequestApproveResponse`, and `Deny` returns `*anthropic.BetaSpendLimitIncreaseRequest`, the same type that `Get` returns. Note also that the Go methods are nested under `SpendLimits`, while the HTTP path is /v1/organizations/spend_limit_increase_requests and does not sit under /spend_limits.